To pass a highlighted paragraph to Claude on an iPhone, select the text and open the Share menu, which can send it straight to Claude. To start through Siri, ask it to "Ask Claude" and give the message when Siri prompts for one. To start from the keyboard, enter "Ask Claude" in Spotlight search. These three gestures all invoke the "Ask Claude" intent of Claude for iOS, which needs iOS 18 or later, works without opening the Claude app, and draws on the overall usage limit.